**I thought `tab_opened` was only for `new_tab`. What about a link that opens in its own tab?**

It covers any call that opens tabs. In Claude's browser use tool (`browser_toolset_20260801`), `state_changes` is the field of the `browser_state` block that reports a call's side effects. Add one `tab_opened` entry per tab the call opened that remains open when the call completes, and make sure each of those IDs is also listed in `tabs`. A tab that opened and closed within the call gets no entry. Download events are reported in the same field.

```json
{
  "type": "browser_state",
  "tabs": [
    { "tab_id": "tab-1", "title": "Documentation", "url": "https://example.com/docs", "active": true },
    { "tab_id": "tab-2", "title": "Pricing", "url": "https://example.com/pricing" }
  ],
  "state_changes": [{ "type": "tab_opened", "tab_id": "tab-2" }]
}
```